The memo template for the `fto-triage` skill, which does freedom-to-operate triage in the ip-legal plugin of Anthropic's claude-for-legal repository, has nine sections after its disclaimer and triage result. They appear under these headings:

```markdown
## Subject
## Search scope
## Patents identified
## Claim charts — first pass
## Open questions
## Signals (not confirmed patents)
## Recommended next steps
## Willfulness note
## Citation verification
```

Signals get their own heading, separate from the patents actually identified.